Titan MCP, the integration that the Titan Email plugin uses to connect Claude to a Titan business email account, allows Claude to make changes as well as read. Claude can send and reply to email, create calendar events with invites, create and complete tasks, create folders and labels, set up mail filter rules, and apply labels to messages. The Titan Email listing carries a warning about two of these actions: "Sending email and creating events notify other people, so review these before approving them."